**What information does the breakdown-diagnosis skill in Claude for Manufacturing actually look at when a machine goes down?**

The breakdown-diagnosis skill, part of Anthropic's Claude for Manufacturing plugin in the GitHub repository anthropics/claude-plugins-official, draws on five kinds of evidence. Ranked by value, they are free-text close-out notes, the sensor window, maintenance history, photos, and the manufacturer's manual. Its reference file, evidence-sources.md, remarks that this order "is not the order anyone expects." The same file explains why the skill exists: a technician at a stopped machine has all five within reach and no time to assemble any of them, and the skill fills that gap. The plugin is a reference implementation and is not actively maintained or monitored.